**Does an outcome behave differently if I pass it in `initial_events` instead of sending it afterward? Claude Managed Agents, Python SDK.**

It is the same `user.define_outcome` event under the same rules. What you gain is one round trip in place of two, because the session is created already seeded with its task and rubric:

```python
session = client.beta.sessions.create(
    agent=AGENT_ID,
    environment_id=ENVIRONMENT_ID,
    initial_events=[{
        "type": "user.define_outcome",
        "description": "Build a DCF model for Costco in .xlsx",
        "rubric": {"type": "text", "content": RUBRIC_MD},
    }],
)
```

Here `RUBRIC_MD` holds the Markdown criteria. The Managed Agents beta allows only one `user.define_outcome` in that array. A second one rejects the entire create with a 400, and so does an outcome that lacks a `rubric`.